Wen wrote a job that matches the files Claude fetched from a team's storage integration against originals by checksum, and it crashes on records where the checksum is missing. The records are `claude_file_imported` activities from the Compliance API activity feed (`GET /v1/compliance/activities`), written when Claude downloads a file, or part of one, from a connector.

Their `file_sha256` field is the SHA-256 digest of the file's contents in lowercase hex, and it is null in three cases: the file was downloaded in parts, the download didn't finish, or the organization has a customer-managed key. Wen's job should skip checksum matching when the value is null or absent. It can still report `mcp_server_id` (the connector's ID) and `size_bytes` (the whole file's size), which the activity always carries.